**Here's a weird one. On Linux I've got a folder actually named `build*`. I read-denied it in srt with `/**` on the end and re-allowed a subfolder, but the files already in there stay hidden. What gives?**

The pattern reading of your entry is matching the folder. In Anthropic Sandbox Runtime (srt), a `*` or `?` in a folder's name also matches itself as a pattern, as do a `[` or `]` without its partner and brackets that spell no set. Inside `build*`, `notes (draft?)` or `[user-id]`, a deny ending in `/**` is therefore applied as a pattern. On Linux, every entry beneath the directory then keeps its own mask, so an `allowRead` beneath it opens only what is created later.

The srt README's advice is to write such a deny without the `/**`.